**Routine versus review-flag actions in the claude-for-legal written-consent skill**

Before it looks for precedent, the `written-consent` skill in Anthropic's claude-for-legal corporate-legal plugin sorts each board action into one of two classes. The skill drafts unanimous written consents, which approve actions without a meeting.

| Routine — direct precedent likely | Review flag — major one-off, outside counsel prudent |
|---|---|
| Officer appointment or removal | M&A transaction (acquisition, merger, asset purchase, investment) |
| Equity grant (option, RSU, restricted stock) to existing plan participants | Equity issuance to a new investor |
| Bank account authorization or signatory update | New financing round or debt facility |
| Approval of a contract below a material threshold | Approval of an agreement that itself requires board approval under the charter or stockholder agreements |
| Annual authorization resolutions (tax matters, benefits plans, etc.) | Change-of-control provision or trigger |
| Intercompany loan or services agreement at arm's length terms | Dissolution, winding down, or bankruptcy filing |
| Registered agent or registered office change | Material real estate transaction |
| | Any action that will appear as a board approval exhibit in a future financing or M&A data room |

Equity appears on both sides, divided by recipient: grants to existing plan participants are routine, while issuance to a new investor is flagged.

Only the review-flag class triggers this notice, which the skill tells Claude to show before drafting:

> ⚠️ **Outside counsel review recommended.** This looks like [action type], which is a major corporate action where a precedent-adapted draft may not be sufficient. Consider having outside counsel review before circulation. Want me to proceed with a draft anyway?

The notice is a prompt, and the user can proceed. A separate rule halts drafting when a major action is paired with a request for same-day signature.